Grafana Assistant, the Claude-powered multi-agent assistant from Grafana Labs, was developed on a timeline that Anthropic's Grafana case study gives in two figures. The team built prototypes in under one week. It then reached a full private preview in under eight weeks. The assistant is the tool through which Grafana users work with observability data in natural language.